Tomás drives a delivery van and sings on weekends. He has recorded himself singing on his phone, he has a guitar backing track that he made earlier, and he wants a single file in which the guitar doesn't drown out his voice.

Song Generator, a Claude marketplace plugin made by MegaScenes, is meant for this job. It is described as a vocal arranger: it mixes a person's own voice recording with their accompaniment audio and adjusts the levels. The result is saved in the person's MegaScenes library.

Tomás has to bring both pieces of audio himself. Despite its name, Song Generator does not create speech or music from a prompt, so a written request for a new melody or a synthetic singer falls outside what it does. His own vocal and his own guitar track are the material it works with.